**Design note: finding out that a customer has unlinked**

Our product uses Linked billing from Claude Platform OAuth (beta), so customers' Claude organizations pay for their requests. Any customer can unlink our app whenever they choose, from their Linked platforms page at platform.claude.com/keys/linked-platforms. Anthropic sends us no notice of it, which means our own checks decide when we learn of an unlink.

There are three points at which a link-status check can run:

- **On refusal.** When a request is refused, we find the cause of the refusal and check whether the customer is still linked.
- **Before billing.** We check when the customer starts something in the product that bills them.
- **On a schedule.** We check every customer and refresh our record of who is linked.

More frequent checks reveal an unlink sooner, and they cost more requests. We choose the before-billing check together with the check on refusal.

An unlink by the customer can be the start of a move to another of their Claude organizations. The approval page offers only the already linked organization until an unlink happens, so a move always includes one. If the customer has unlinked already, we skip our own unlink and send them to approve with their existing user profile and the same scope. We then save the new `connection_id` over the old one, along with new OAuth tokens where we use them.

During such a move, refusals are expected. Requests that bill the customer fail from the unlink until we exchange the code of the approval for the other organization. When we control the timing, we wait until an Admin or Billing member of that organization is ready to approve.